**Q: I'm writing a switch over `paused_reason.error.type` for Claude Managed Agents deployments. What do `organization_disabled_error` and `unknown_error` cover?**

`organization_disabled_error` means the organization that the deployment belongs to is disabled. It concerns the organization as a whole, unlike values such as `vault_archived_error` or `file_not_found_error` that name a single dependency.

`unknown_error` is the fallback variant, used when an unrecognized error auto-paused the deployment. It matches a run whose own `error.type` is `unknown_error`.

In the Claude Managed Agents beta, both values appear under `paused_reason.error` when `paused_reason.type` is `"error"`, meaning a scheduled fire recorded a failed run whose error auto-paused the deployment. Give `unknown_error` its own case in the switch, since it is a defined value that your code can receive.